How long should an email to a prospect be? A freelance IT installer has four to send today: one to a stranger, a second nudge to someone silent, one to a contact a client referred, and one after yesterday's site visit. The Slop Test, a reference file of the outreach-composer skill in Anthropic's small-business plugin, sets a word ceiling for each kind of message.

A cold first touch may run to 120 words. A follow-up is capped at 60 words. A warm or referral message gets the most room, at 150 words. A post-meeting message stops at 100 words. Claude is told to run every draft through the test before showing it to the owner, and a draft over its ceiling is to be cut rather than tightened.